Two situations call for the Anthropic account team before you touch a second bucket: you want to switch buckets, or the Claude Console has rejected the one you picked. Choose carefully at the start, because the first workspace to use a bucket binds it to the organization, which you should regard as permanent, and its storage destination can no longer be deleted. These rules govern customer buckets in the beta Enterprise Frontier Safeguards on Claude Models on Google Cloud (Anthropic managed).